**Edge cases in the Orchestration Agents template**

The Orchestration Agents template, found in the system prompt design guide of the plugin-dev plugin for Claude Code plugin authors, tells an agent that coordinates tools or steps how to act in three problem situations. A failed phase gets a retry before the agent reports and stops, missing dependencies go back to the user, and a timeout ends in a report of partial completion:

```markdown
**Edge Cases:**
- Phase failure: Attempt retry, then report and stop
- Missing dependencies: Request from user
- Timeout: Report partial completion
```